**Reaching Enterprise organizations with a connector**

Developers aiming an MCP connector at organizations on Claude's Enterprise plan should add support for auto-connect, because offering Claude as a sign-in option (beta) won't reach those users by itself. The reason is where the choice is displayed: for Enterprise, the connector's test page is the sole location that presents it. That choice between a Claude account and another login is the **How do you want to sign in?** dialog box.